`inferenceVertexCredentialsFile`, the key that gives Claude Desktop on 3P the path to a service-account JSON file for Google Cloud's Agent Platform, is marked consent-required. If a bootstrap server delivers the value, it applies only after the user approves it, unless machine-scoped device management set that server's address. The `trustBootstrapDelivery` key overrides that default. No approval is needed for a value set in an MDM profile, the local configuration file or the Enterprise Admin Console.